**Case study: extracting a comment thread with Claude structured outputs**

A team wanted Claude to turn a discussion page into JSON through structured outputs, the Claude API features that hold a response or a tool's input to a JSON schema. Their first schema defined a comment whose `replies` field held more comments. That definition refers to itself, and recursive schemas are not supported.

They flattened the tree into a list in which each comment names its parent. Reuse through `$ref` and `$defs` is supported, so the comment shape is still defined once:

```json
{
  "type": "object",
  "properties": {
    "comments": {"type": "array", "items": {"$ref": "#/$defs/comment"}}
  },
  "required": ["comments"],
  "additionalProperties": false,
  "$defs": {
    "comment": {
      "type": "object",
      "properties": {
        "id": {"type": "string", "format": "uuid"},
        "parent_id": {"type": ["string", "null"]},
        "posted_at": {"type": "string", "format": "date-time"},
        "votes": {"type": "integer"},
        "status": {"type": "string", "enum": ["visible", "hidden"]}
      },
      "required": ["id", "parent_id", "posted_at", "votes", "status"],
      "additionalProperties": false
    }
  }
}
```

Both objects set `additionalProperties: false`, which every object must do; no other value is supported. Besides `enum`, the schema could have used `const`, `anyOf` or `allOf`.

Two wishes from the first draft moved into application code. A floor of zero on `votes` would have needed `minimum`, and the numerical constraints `minimum`, `maximum` and `multipleOf` are unsupported, as are complex array constraints. A length cap on identifiers would have needed `maxLength`, which is unsupported along with `minLength`.

The types posed no problem, since object, array, string, integer, number, boolean and null are all accepted. The two formats used here come from a list of ten: `date-time`, `time`, `date`, `duration`, `email`, `hostname`, `uri`, `ipv4`, `ipv6` and `uuid`.